Missing `input_transformations` in Claude responses from Google Cloud should prompt a look at the outgoing headers before anyone concludes that the history is intact. A client that repeats `anthropic-beta` once per beta gets only one of those headers read there, and the others are ignored. Thinking blocks may then be dropped with no report. Joining the names with commas in one header fixes the delivery, and the name that the reporting depends on is `thinking-binding-controls-2026-08-01`:

```
anthropic-beta: mid-conversation-tool-changes-2026-07-01,thinking-binding-controls-2026-08-01
```